Before adding a project tracker to his team's AI assistant, an engineering lead wants to know how many tools it brings and what they are called.

Saga — Project Tracker for AI Agents, a plugin in the Claude marketplace, has 31 focused tools with safety annotations, according to its listing. Each tool name begins with the kind of thing it works on. The set includes:

```
tracker_init     tracker_dashboard
project_create   project_list    project_update
epic_create      epic_list       epic_update
task_create      task_list       task_get        task_update
subtask_create   subtask_update  subtask_delete
```

The `project_`, `epic_`, `task_` and `subtask_` names follow Saga's hierarchy of Projects > Epics > Tasks > Subtasks. `tracker_dashboard` returns a full overview with a natural language summary in one call. These 15 names are part of the 31; other tools handle comments, templates, notes and batch task updates.